**Following three projects into a cost report**

In Claude Enterprise, project tags (beta) decide which total a claude.ai project's usage and cost fall under. Each project tag pairs a *tag key*, the category you report on, with a *value*, the code itself. In `cost_code` = `CC-4410`, the tag key is `cost_code` and the value is `CC-4410`. The claude.ai interface calls a tag key simply a "tag." A tag key accepts either any valid value or only the values on a list that it keeps.

Consider an organization with two tag keys and three projects:

| Project | `cost_code` | `team` |
|---|---|---|
| Market analysis | `CC-4410` | `research` |
| Contract review | `CC-4410` | `legal` |
| Hiring plans | `CC-2075` | `people` |

Every project here carries two project tags, which is allowed: a project can have several, with one value for each tag key. Market analysis can't hold two `cost_code` values at once.

A report grouped by a tag key adds up usage and cost by value. Grouped by `cost_code`, the report shows two totals. `CC-4410` combines Market analysis and Contract review, and `CC-2075` holds Hiring plans alone. Grouped by `team`, the same projects land in three separate totals, because no two share a value.

Now suppose that Contract review is moved to `CC-2075`. Usage is attributed to whichever value the project held at the moment the usage happened, so Contract review's earlier activity remains in the `CC-4410` total. Only activity after the change is added to `CC-2075`.